**The `mcp_tool_use` input block**

`mcp_tool_use` is a content block type for input messages in the beta Messages API of the Claude API, where MCP is the Model Context Protocol. Besides `type`, four fields are required: `id` (a string), `input` (a map), `name` (a string) and `server_name`, which is the name of the MCP server. `cache_control` is optional and may be null.

```json
{
  "type": "mcp_tool_use",
  "id": "<tool use id>",
  "name": "lookup_item",
  "server_name": "inventory",
  "input": {"item": "A1"}
}
```